To see what the security scan said about a Claude plugin version at the time its allowance was granted or revoked, check the snapshot attached to the override event in the compliance activity feed. The snapshot captures whichever scan was in effect for that version then. A null value means either that no scan existed for the version or that its result was unreadable, so null alone does not distinguish the two. The snapshot is the optional `scan` object of `claude_plugin_security_scan_override_updated`.